With only one model left after an access check, a sweep can rank parameter settings for that model but cannot compare across models, and the user should hear this before anything launches. Lack of API access is the sole reason to remove a family, since Haiku, Sonnet and Opus are all kept by default. The user is asked about access and about the number of trials to average, but is not asked to trim the grid. These are the instructions that the eval-audit-and-sweep skill, from the "Picking the Right Model" workshop, gives Claude.